# Code review: a session runner on the TypeScript Agent SDK

**Comment 1: zero isn't the end of the session.**

```typescript
if ("queued_turn_count" in message && message.queued_turn_count === 0) {
  sessionFinished = true;
}
```

`queued_turn_count` (Agent SDK v0.3.242 or later) only counts messages still in the command queue that were sent with `origin: { kind: "human" }`. Task notifications and messages lacking that `origin` go uncounted, so another turn can arrive after a `0`. Please don't mark the session finished on this check alone.

**Comment 2: the launch script alters stdin.**

```bash
{ echo "starting"; cat; } | claude "$@"
```

Claude Code expects the `initialize` control request as the first line on stdin. With anything else first, startup is refused with the `startup_failure_reason` value `initialize_not_first` (Claude Code v2.1.317 or later). A wrapper has to pass stdin through unchanged:

```bash
exec claude "$@"
```

**Comment 3: settings are supplied two ways.** The runner sets `settingsDelivery` to `'initialize'` and also passes `--settings` in `extraArgs`. That combination is a case where Claude Code can't use the settings the SDK sent over stdin, reported as `initialize_fields_not_delivered` on Agent SDK v0.3.345 or later.

**Comment 4: startup failures can slip past the handler.** The error path reads only `startup_failure_reason`, the field (Agent SDK v0.3.274 or later) that says why Claude Code refused to start. Without `CLAUDE_CODE_STARTUP_FAILURE_RESULTS`, the result arrives for just some values, and stderr and the exit code need checking too. To cover every `SDKStartupFailureReason` value, add this option:

```typescript
env: { ...process.env, CLAUDE_CODE_STARTUP_FAILURE_RESULTS: "1" },
```